**Q: Slightly panicking. I swapped in a new self-issued cert on our Claude Enterprise MCP tunnel, and the last relevant thing in the proxy log is `reload cert failed`. Which certificate is being served right now?**

The old one. When the `mcp-proxy` log shows `reload cert failed` and no reload comes after it, the proxy keeps serving the previous server certificate.

The fix is to correct the certificate files. A successful load is marked by `TLS certificate reloaded`, which shows up within 2 minutes of writing the files. Keep the old certificate's expiry date in mind while you work, because no job renews a certificate that you issued and requests fail when it expires.